`FileUploadParams` and `FileMetadata` are the input and the output of a file upload in the Anthropic Java SDK. The first describes the file to send, and the second is what `client.files().upload(params)` returns. Both live in the `com.anthropic.models.files` package.

```java
import com.anthropic.models.files.FileMetadata;
import com.anthropic.models.files.FileUploadParams;

FileUploadParams params = FileUploadParams.builder()
    .file(
        MultipartField.<InputStream>builder()
            .value(Files.newInputStream(Paths.get("/path/to/file.pdf")))
            .contentType("application/pdf")
            .build()
    )
    .build();

FileMetadata fileMetadata = client.files().upload(params);
```

`MultipartField` holds the file's content, and `client` is an `AnthropicClient`.